Links to sources accompany Claude's accurate, informative answers once a customer starts asking about needs that are specific to insuring an electric vehicle. Before that point, the same customer has received a warm welcome that started the conversation, followed by relevant details about electric vehicle coverage for their new car. This sequence is the beginning of the example car insurance support chat that Anthropic uses to show an ideal interaction for a chatbot built with Claude.